# Troubleshooting: a model router activity shows `enabled: false` after the router was selected

**Symptom.** An administrator selects the model router for unified Chat and Cowork for the built-in Admin role. The Compliance API feed (`GET /v1/compliance/activities`) then returns an `org_model_router_updated` activity whose `enabled` field is false, and a report built on the feed describes the router as switched off.

**Cause.** The boolean `enabled` says whether the router is now on for the organization or role that the activity concerns. Selections for the built-in roles appear in two separate optional fields:

- `enabled_for_admins` says whether the router is now selected for the built-in Admin role.
- `enabled_for_owners` says whether it is now selected for the built-in Owner and Primary Owner roles.

Whenever the router is selected for one of these built-in roles, `enabled` is false. A false value alone therefore does not show that nobody has the router.

**Fix.** Read both role fields before interpreting `enabled`. A null in either one means that this update did not change that selection, so it must not be treated as false.

**Further checks.**

1. Confirm the scope. `principal_type` is `"org"` for the whole organization, `"rbac_role"` for a single role, or `"unspecified"`, and `principal_id` identifies the organization or role. A change for one role is easy to misreport as an organization-wide change if these fields are skipped.
2. Confirm the activity type. `org_model_low_agentic_mode_updated` also concerns unified Chat and Cowork and also has `enabled`, `principal_type` and `principal_id`, but it records efficient mode being turned on or off. Its `enabled` value refers to efficient mode and not to the router, and it has no `enabled_for_admins` or `enabled_for_owners` field.